# Troubleshooting: a 400 error partway through a Claude API conversation

**Symptom.** A conversation through the Claude API works for several turns, and then a request returns a 400 error instead of a reply.

**One cause to check.** The app may have changed something it had already sent. Claude's replies can include thinking blocks, which contain Claude's thinking before the answer, and the app sends them back as part of the conversation. If an earlier part of the conversation is altered, that saved thinking no longer matches it. On some models, including Claude Opus 5.6, the API can then return a 400 error.

**What to inspect.** Three things should stay the same during a conversation. Compare the failing request with the one before it:

- **Messages.** Has any message in the list been edited? Claude's own replies count as messages here.
- **System prompt.** Is it the same as on earlier turns?
- **Tools.** Tools are functions that Claude can use. Are they the same ones as before?

Look also at how replies are stored. Every block of Claude's reply should be saved exactly as Claude sent it, even a block that looks empty, because sending the thinking blocks back with the next message lets Claude build on that thinking.

**Fix.** Stop rewriting what has been sent. If the edit was made to repair a mistake, such as a customer who typed the wrong order number, leave the mistaken message as it is and put the correction in the next message.